**We never wrote a model list for Claude Desktop on 3P; it picks the models up from our provider. Do I need a list before I can control the starting effort or make every chat start on the default?**

No list is needed. When `inferenceModels` is unset and your provider and credential kind support model discovery, Claude Desktop on third-party (3P) fills the picker from the provider's model list at launch. Both keys work in that setup:

- `defaultModelEffort` sets the effort level that the default model starts at, in place of its recommended level.
- `alwaysStartWithDefaultModel`, set to `true`, starts every new chat, task, and Code session on the default model at its starting effort level, not on the user's last choice.